**Q: I'm planning to run asset-comps overnight with nobody watching. If the drug name I give it is obscure, I assume Claude is told to fill in the basics from what it already knows and carry on?**

No. The enumeration phase of asset-comps, a skill in Anthropic's anthropics/life-sciences repository, tells Claude to profile the subject asset from sources and not from memory. That profile covers company, target, mechanism, stage in the indication and region, key clinical data and any stated development timeline. The reason given is that tiering and every later comparison depend on it.

When the asset can't be identified, the instruction is to stop and ask the user. On an unattended run like yours, Claude is to say why in `iteration_notes` in `progress.json` and end the run.